Reading the request logs of a moving-company quote assistant, a junior developer finds the string `dreaming-2026-04-21` on some outgoing calls. He takes it for a leftover debug tag and drafts a change to strip it out.

That string is a beta header, and it has to stay. On Claude Platform, beta headers are the way a developer opts in to experimental features and new model capabilities before they become part of the standard API. This one unlocks dreams, a research preview in Claude Managed Agents in which Claude reads a memory store and past session transcripts and writes a cleaned-up store. Dream endpoints require it, and `managed-agents-2026-04-01`, the header for session calls, does not grant access to dreams by itself. The SDK sets the right header on each call, which explains how it can appear without anyone typing it.